Developers looking for a worked example of turning plain-language questions into SQL with Claude can find one in the Claude Cookbook. The example combines chain-of-thought prompting, Retrieval Augmented Generation (RAG) for more complex databases, and self-improvement, in which Claude's outputs are iterated on. Mahesh Murag is the author, and the publication date is September 23, 2024. The guide, which uses `claude-sonnet-5-5`, is titled "Text to SQL with Claude".